Only three arguments are mandatory when the Anthropic Terraform provider manages Claude Managed Agents on Amazon Bedrock. They state the platform, an AWS region that offers Claude Managed Agents, and the AWS account, under the names `platform`, `aws_region` and `aws_account_id`. The shortest valid block therefore has no project line, as shown here. To name an Amazon Bedrock project such as `proj_01AbCdEf23GhIj`, add the one optional argument of the four, `workspace_id`.

```hcl
provider "anthropic" {
  platform       = "bedrock"
  aws_region     = "us-east-1"
  aws_account_id = "123456789012"
}
```